An operations director is told that thousands of records failed to match between the shop-floor exports and the ERP. Before sending people to hunt for bad data, she wants to know what kinds of failure these are.

Step 6 of the data-consolidate skill, in the Claude for Manufacturing plugin, places every unmatched record in one of eight mismatch classes defined in `reference/mismatch-classes.md`. Each class is reported separately, with counts and with example rows.

The date window class is checked first, because it explains most large mismatch counts. The skill warns that reporting the other seven classes on top of an unnoticed window gap sends someone chasing problems that do not exist. The director learns whether the sources cover different dates before anyone is sent after the rest.